Claude for Nonprofits includes a plugin of fundraising skills that run in Claude Cowork. These skills take on the first pass of common fundraising work: finding funders that give to an organization's cause, checking those funders' eligibility requirements, pulling figures from past proposals into a new draft, choosing a story for an appeal, and comparing outcomes and spending with an award letter. Individual skills in the plugin include /funder-and-grant-research and /grant-reporting. What Claude produces is research or a first draft based on the organization's documents, which a staff member reviews before using it.